A hospital network's security operations team runs three shifts. To save setup time, they keep one login open on the wall-desk machine, and a contractor has installed a browser add-on that lets colleagues at home ride along in the same Claude session.

Both shortcuts are prohibited at every access level of Anthropic's Cyber Verification Program. Under its Personal Access rule, each Approved User (a person approved to use the grant) must sign in as themselves. Shared sign-ins, seats, sessions, and workload identities are not permitted, and neither are browser extensions or proxy tools that expose a session to people who are not Approved Users meeting all the requirements. Each analyst needs their own sign-in. The administrator must also leave user profiles enabled on the Granted Workspace, the workspace the grant covers, so every request can be attributed to a named user or workload identity.